**Q: First week with Claude Managed Agents. Does a session look up the agent's `workflows` setting live, or at some fixed moment?**

At a fixed moment: creation. A session takes its own copy of the dynamic workflows setting when you create it, and later edits to the agent don't reach it. If you enable `workflows` on the agent today, sessions that already exist keep what they copied, and only sessions created afterward can use the new value. Disabling works the same way, so an older session created with workflows enabled still has them.

To test a change, update the agent and then create a fresh session with it. Managed Agents is in beta, and the `multiagent_20261001` type that holds `workflows` isn't available on Amazon Bedrock.